`blockedMarketplaces`, the managed-only Claude Code setting that blocks plugin marketplace sources for an organization, can reach beyond Claude Code. If the key is set in the claude.ai admin console, claude.ai also applies it when anyone in the organization adds a marketplace from a git repository on claude.ai. In Claude Code itself, the blocklist is checked on marketplace add and on plugin install, update, refresh and auto-update.